**Q: When should I write chain of thought instructions by hand?**

Chain of thought prompting means requesting step-by-step reasoning before the answer. Anthropic's article "Best practices for prompt engineering for 2026," dated November 10, 2025, lists four situations for it:

- Extended thinking, Claude's feature that automates structured reasoning, isn't available. The article's example is the free Claude.ai plan.
- You need transparent reasoning that you can review.
- The task requires multiple analytical steps.
- You want to ensure the AI considers specific factors.

The article treats extended thinking as generally preferable when it is available, and it says that understanding the manual technique remains valuable when the feature is missing or when you need reasoning you can review.